Leila's invoice-extraction service showed a healthy success rate, yet some invoices never got processed. Turns that gave up after repeated API failures were being counted as finished, and runs that exhausted their budget gave no reason at all.

The Claude Agent SDK for TypeScript fixed this in version 0.3.204 by adding four `terminal_reason` values, which state why a turn ended: `api_error`, `malformed_tool_use_exhausted`, `budget_exhausted` and `structured_output_retry_exhausted`. Previously, turns that died on exhausted API retries or a malformed-tool-use give-up reported `completed`, and budget and structured-output exhaustion results omitted `terminal_reason`. Commands consumed by such turns also began reporting the `command_lifecycle` state `cancelled` instead of `completed`. After upgrading, Leila can count these four reasons as failures and flag those invoices for another look.